Stage-lighting control software has to work on opening night, so a theater-tech vendor is tempted to push its Claude Opus 5.5 coding agent one notch harder on every job.

The control for this is effort, the Claude Platform setting that exchanges cost for intelligence, and the step from `high` to `xhigh` has been measured. On Anthropic's internal agentic-coding benchmark of 370 repository tasks, run September 19 to 20, 2026, Claude Opus 5.5 alone solved 88.4% of attempts at `high` for $1.38 USD each and 91.1% at `xhigh` for $4.11 USD each. That is 2.7 points for roughly three times the cost.

The two numbers are not equally firm. The `high` result comes from five attempts per task, while `xhigh` had one, with 369 of 370 tasks scored after a setup-check failure. The vendor should try `xhigh` on its own tasks before applying it everywhere.